**Can I find out before the first session whether my cluster will accept the Sandbox that `cma-dispatcher` builds?**

Yes, on the direct path (`-claim-mode direct`), where `cma-dispatcher` creates each CMA session's Kubernetes Agent Sandbox itself rather than through a SandboxClaim. Its preflight takes the Sandbox it would create from the template and submits it as a dry-run create. That object includes the reference to the nonce Secret, the per-sandbox secret that the fetch container presents to prove the pod's identity.

Two conditions must hold for the check to pass. The dry-run create has to succeed, and the schema that the cluster serves may not drop any field from the Sandbox.